**Where's the scanning switch, and who can flip it?**

*Looking for the on/off control for plugin security scans in Claude Enterprise. Do I need to be an Owner?*

Go to **Policy** in **Organization settings** (https://claude.ai/admin-settings/skills?tab=policy) and turn **Skill and plugin security scanning** on or off. Where **Policy** is its own page, the same switch is called **Plugin security scanning**.

Owners and Primary Owners can change it, and so can anyone with a custom role that has **Libraries** set to **Can manage**. Before changing it, note that turning it on doesn't scan the skills and plugins you already have, and turning it off lets members use ones the scan blocked.